Security for the Claude API memory tool sits with the developer because of how the tool works. Claude only requests operations such as `view`, `create` or `delete`, and your application runs every one of them against storage that you control. The safeguards are therefore yours to build. They include validating every path so that nothing escapes `/memories`, capping how large a file can grow, periodically deleting files that have gone unaccessed for a long time, and stripping sensitive data before a write when stronger guarantees are wanted.